On Friday, Tomás plans to require API keys for everyone who signs in to Claude Code through his game studio's Claude Console organization. He wants a checklist so that Monday doesn't start with lockouts.

The setting he will turn off is **Allow signing in to apps without an API key**, and two groups need attention beforehand.

For developers who use Claude Code with Console, he checks on the Security page that **Allow creating new API keys** is on and gives each person a role that can create API keys, such as the Claude Code role or the Developer role. They need both to keep signing in.

Users of other apps are affected as well. They will no longer be able to run `ant auth login` or sign in to Claude Desktop with a Console account, so Tomás has them use an API key with `ant` and with Claude Desktop.